**Briefing: AI Server hosting in Opus Growth**

*What it is.* AI Server is the website hosting offered by Opus Growth, a Claude marketplace plugin otherwise centered on managing ad accounts by chat. The hosting is Opus Growth's own. No third-party host is involved, and both the servers and the DNS are run by Opus Growth.

*What the connector can do.* For an AI Server website, the Opus Growth connector can:

- create a site
- deploy the site's files and edit them
- manage DNS verification and mail records
- set 301 redirects
- back up the site's database or restore it

The plugin's tool list includes `ai_server_create`, `ai_server_edit` and `ai_server_read`.

*How changes are controlled.* Any change to an AI Server site first returns a preview. It takes effect only with `confirm=true`, after the user has approved it. Setting a 301 redirect or restoring a database therefore produces a preview before the site is altered.

*Relation to the advertising side.* Campaign work follows the same pattern. The listing says that Opus Growth builds a Google Ads, Meta Ads, Microsoft Advertising, TikTok Ads or LinkedIn Ads campaign from the user's brief, and that every change there is likewise displayed as a preview and applied only after the user's confirmation.